Named attorneys and specific time slots, shown in real time, are what a user sees when arranging a consultation through LegalZoom's plugin in the Claude marketplace. The same feature checks what the user's plan entitles them to, finds the legal specialty that fits, and gathers the relevant documents. These tasks belong to the LegalZoom plugin's `attorney-assist` skill, which needs a LegalZoom Business Attorney Plan.